Before writing the code that renders search results for a toy retailer, a frontend contractor named Aiko wants to know what the backend's vector search hands back.

Her team follows the Claude Cookbook recipe "Retrieval-augmented generation using Pinecone" (February 18, 2024, Python), where `index.query(vector=question_embed.embeddings, top_k=5, include_metadata=True)` produced this shape, shortened here to one match:

```python
{'matches': [{'id': 'description_1771',
              'metadata': {'description': 'Product Name: Scientific Explorer ...'},
              'score': 0.772703767,
              'values': []}],
 'namespace': '',
 'usage': {'read_units': 6}}
```

`matches` is a list, and each entry has four fields: `id`, `metadata` with the stored product text, `score`, and `values`, which was an empty list. Alongside it sit `namespace`, an empty string in the example, and `usage`, whose `read_units` was 6 for that `top_k=5` query. The text Aiko should display is under `metadata`, in `description`.